Finding out why an Anthropic SDK client authenticated with an unexpected credential means checking from the top down. An API key, access token or credentials passed to the constructor override everything else. Next come `ANTHROPIC_API_KEY` or `ANTHROPIC_AUTH_TOKEN`, followed by the profile named in `ANTHROPIC_PROFILE`. The Workload Identity Federation environment variables rank fourth. Last is the active profile recorded in `active_config` inside the configuration directory, or a profile called `default` as the fallback. The SDK stops at the first source that yields a credential, and this ranking is its credential precedence order.